To keep a model template's formulas working during data entry, copied data should go in with Paste Values (Ctrl+Shift+V), figures should match the template's units (thousands, millions or actual values), and signs should follow the convention already in place. Formula cells stay untouched unless the formula is being replaced on purpose, so edits go only to input cells. Templates that rely on iterative calculations need Enable Iterative Calculation switched on. Anthropic's 3-statement-model skill for Claude calls these its "Golden Rules for Data Entry."